Frames are finally reaching Amara's video archiving tool, but the saved images look scrambled and the colors are off. She had reserved three bytes for every pixel.

According to the Zoom plugin's troubleshooting guide for the Zoom Meeting SDK on Windows, raw video frames are in YUV420 (I420) format, not RGB. The buffer size is therefore `width * height * 1.5` bytes rather than `width * height * 3`. A frame consists of three planes: the Y plane takes `width * height` bytes, and the U plane and the V plane each take `(width/2) * (height/2)` bytes. Amara needs to resize her buffer and read the data as those three planes.

The same checklist, which covers corrupted video and wrong frame size or color, also asks whether rotation is handled correctly for 0°, 90°, 180° and 270°.